The per-task auditor prompt template in Anthropic's eval-audit-and-sweep skill gives a model one eval task's prompt (`{prompt}`), reference answer (`{gold}`) and grader description (`{grader_description}`). It tells the model: "Be conservative, only flag when you are reasonably confident." Seven flags are checked: `ambiguous`, `gold_suspect`, `answerable_from_memory`, `grader_too_strict`, `grader_too_lenient`, `trivially_cheatable` and `other`. The prompt ends by fixing the output shape:

```
Return JSON: {"task_id": "...", "flags": {"ambiguous": {"flagged": bool, "reason": "..."}, ...}, "overall": "ok" | "review" | "broken"}
```